In the wiki for a warehouse-robot troubleshooting assistant, an engineer has pasted every Anthropic sentence containing "ZDR" onto one page, assuming that they all describe the same offering. A colleague points out that the Claude API has two arrangements with those letters in their names.

ZDR stands for zero data retention. One arrangement is legacy zero data retention (Legacy ZDR). The other is Enterprise Frontier Safeguards (EFS ZDR), which is in beta and still rolling out. During the rollout, a simple rule sorts the quotes: a reference to "ZDR" in Anthropic's documentation means Legacy ZDR, unless it appears in the Enterprise Frontier Safeguards guide.

The engineer notes where each sentence came from. Anything copied from outside that guide goes under a Legacy ZDR heading and is not read as a statement about EFS ZDR.